**`max_items`**

`max_items` is an optional Number argument of `anthropic_beta_vault_credentials`, the data source in the public beta Anthropic Terraform provider that lists the credentials in a vault. It sets the maximum number of items to fetch. When the argument is unset, or when it is set to 0, there is no cap and all items are fetched. The block below fetches at most 10 credentials.

```hcl
data "anthropic_beta_vault_credentials" "example" {
  vault_id  = var.vault_id
  max_items = 10
}
```